**`from_shared` blocks for task text**

A `from_shared` block in `differentiation.json` pulls content that was registered once in the file's `shared` block into a document. The `k12-lesson-differentiation` skill from anthropics/k12-teacher-skills requires every tier document (the three leveled student worksheets) to get its task text this way:

```json
{"type": "from_shared", "key": "t1", "label": "1"}
```

Re-typing, rewording or splitting task text into a document's own blocks is forbidden, so that the teacher plan and all three tiers remain verbatim-consistent.